# Decision guide: org-wide or per-user queries on List chats

The Claude Compliance API's List chats endpoint, `GET /v1/compliance/apps/chats`, works in two modes. A per-user query sets `user_ids[]`, with at most 10 users per request. An org-wide query omits that parameter. The questions below point to the right mode.

**Must you step back to an earlier page?** Choose per-user. Backward pagination sends the response's `first_id` as `before_id`, and it is available only when `user_ids[]` is set. An org-wide query does not accept `before_id`. Forward paging passes `last_id` as `after_id`.

**Are you looking for recently changed chats?** Choose org-wide with `order_by=updated_at`. That sort key is rejected alongside `user_ids[]`, and pairing `user_ids[]` with an `updated_at.*` filter is deprecated, with HTTP 400 rejection after 2026-09-22. Confirm first that the change you care about registers. A new message, a move into or out of a project, and a deletion in claude.ai all update `updated_at`. A rename or another edit is not guaranteed to.

**Do you want chats from particular projects?** Choose per-user, because `project_ids[]` requires `user_ids[]`. Expect no tag data from such chats: the `tags` map is empty while a chat is in a project, and it never includes the project's own tags.

**Do you plan to sort chats by tag afterwards?** Treat `tags` with care in either mode. It lists the key and value text of tags set directly on the chat. Apart from the project case, it is also empty for chats with `deleted_at` set, for chats whose tags aren't served, and for chats that have no tags, so `{}` cannot be read as "untagged".